**Every ticket that hits our help desk needs a label, and the volume is huge. What would you put in the `model` field of the Claude API call?**

Put `claude-haiku-5-5` there. That ID selects Claude Haiku 5.5, the fastest and most cost-effective current Claude model. Labeling a ticket is a simple request repeated many times, and Haiku 5.5 handles that kind of work at `low` effort, which you set through `output_config`. In the Python SDK, with your prompt in `classification_prompt`:

```python
import anthropic

client = anthropic.Anthropic()

message = client.messages.create(
    model="claude-haiku-5-5",
    max_tokens=2048,
    output_config={"effort": "low"},
    messages=[{"role": "user", "content": classification_prompt}],
)
```

Consider the larger Sonnet model if your labels call for deep subject matter expertise, complex reasoning, or a large volume of intent categories.